Will a bad beta name simply be overlooked while the rest of a Claude API call succeeds? It won't. The whole request fails with HTTP status `400`, so the mistake shows up as an error instead of passing unnoticed. The error text tells the developer to check platform.claude.com/docs or to retry with the header removed. Removing it also means that the experimental feature is no longer requested. This strict handling is how the API treats an unexpected value in `anthropic-beta`.